**Q: What stops a contributor from pointing validate-plugins at an arbitrary server? Could I allow an IP address by listing it?**

The `validate-plugins` action in anthropics/claude-plugins-community, which clones external Claude plugins during CI, has an SSRF (server-side request forgery) guard. Before any clone, it checks the URL's host against the `allowed-hosts` input. That allowlist defaults to `github.com gitlab.com bitbucket.org`. Listing an IP address would not work, because bare IP addresses are always rejected. For local runs of the action's scripts, the allowlist is supplied as an environment variable:

```bash
export ALLOWED_HOSTS="github.com gitlab.com bitbucket.org"
```